The link labels in the Claude Console have counterparts that code can read. A profile never linked to your app, shown as **Not linked**, comes back from the API as `not_connected`. One that was linked but whose connections have all ended, shown as **Unlinked**, comes back as `disconnected`. An active connection, shown as **Linked**, is `connected`. In the Claude Platform OAuth beta, these values arrive in `connection_status.type` when you call `GET /v1/user_profiles/{id}` with your client ID in `oauth_app_id`.